Overnight, the Slack tokens for a veterinary clinic's appointment-reminder agent were renewed, and the Java service holding them has to get the new values to wherever the agent's login is stored. That login lives as an MCP OAuth credential in a Claude Managed Agents vault, the store for MCP server secrets, and it can be updated in place through the beta client of the Anthropic Java SDK.

The update addresses the credential by its ID, meaning the `id()` of the object `credentials().create` returned when the credential was first added. The vault ID and the new `auth` values go in `CredentialUpdateParams`:

```java
client.beta().vaults().credentials().update(credential.id(),
    CredentialUpdateParams.builder()
        .vaultId(vault.id())
        .auth(BetaManagedAgentsMcpOAuthUpdateParams.builder()
            .accessToken("xoxp-new-...")
            .expiresAt(OffsetDateTime.parse("2026-05-15T00:00:00Z"))
            .refresh(BetaManagedAgentsMcpOAuthRefreshUpdateParams.builder()
                .refreshToken("xoxe-1-new-...")
                .build())
            .build())
        .build());
```

Since the call needs `credential.id()`, the clinic's service should save that ID when it creates the credential.